Thirty-five operations make up the biggest group of endpoints in the Zoom Contact Center API, and that group is the Queues tag. The next largest counts are 22 for Users, 21 for Address Books, 21 for Campaigns and 18 for Inboxes. The smallest count is 1, shared by the Messaging tag and the SMS tag. These numbers appear in the Contact Center endpoint inventory of the Zoom plugin for Claude.